5 MB, counted in base64-encoded form, is the most that a single image sent to Claude may occupy on Amazon Bedrock or on Amazon Bedrock (bedrock-runtime). Keeping each picture under that figure is one check; the total request size is also lower on these two platforms. A developer using Claude Models on Google Cloud (Google managed) likewise has less room per request than on the Claude API. These are platform-specific size limits of Claude's vision feature.